A genealogy research agent on Claude Fable 5.1 fetches long census transcriptions through a tool. To save tokens, its developer cuts every result older than five turns down to a first paragraph. Earlier reasoning then stops verifying, and the Claude API's diagnosis header reports `tool_results_rewritten` with kind `blocks_modified`.

Under preserved thinking, a replayed `thinking` block is checked against the conversation that came before it, and trimming or clearing `tool_result` content after it was sent changes that conversation. The size limit belongs before the first send: each transcription is bounded as the tool returns it and then left alone. Clearing that has to happen later goes through server-side context editing, using `clear_tool_uses_20250919` under the beta `context-management-2025-06-27`. Pruning on the client is acceptable only at a declared boundary, and only as a pure function of the growing history.